Entering OAuth URLs for a tunneled MCP server happens once, at connector creation, and the only later fix is to delete the connector and recreate it. A Claude Enterprise Owner opens **Organization settings > Connectors** in claude.ai and clears out any connector the server already has, after which every member must reconnect. The Owner then picks the custom option (**Web**, if a type is requested) and types the server's tunnel hostname followed by its path. After expanding **Advanced** where it appears and choosing OAuth as **Sign-in method**, the Owner finds **Tunnel OAuth configuration** beneath **OAuth client**.